Daniel, an architect, has a summary of design changes ready in Claude. His client has never used his firm's tools and is unlikely to sign up for anything just to read a single page. Can Daniel still get it to her from the chat?

He can if he uses the Jetpost plugin for Claude. Jetpost, described in its marketplace listing as a shared inbox for a user, their team and their AI, can share any note by email with anyone, including people who aren't on Jetpost yet. The listing says that clients, partners and new hires can read a note sent this way without an account, so Daniel's client has nothing to register for. He asks Claude in plain words, following the listing's example prompt and substituting her address: "Email this summary to sarah@company.com."